A museum's digital officer is writing a short internal brief on what Claude could look up about whole YouTube channels, the museum's own and those of peer institutions, as opposed to individual videos. She needs exact tool names for the brief.

The vidIQ connector's listing in the Claude marketplace includes these channel-related tools:

```
vidiq_channel_stats
vidiq_channel_search
vidiq_get_channels_by_ids
vidiq_user_channels
vidiq_channel_videos
vidiq_channel_performance_trends
vidiq_channel_analytics
vidiq_subscriber_insights
vidiq_similar_channels
```

Five of the nine begin with `vidiq_channel_`, followed by `stats`, `search`, `videos`, `performance_trends` or `analytics`. Three others use the plural: `vidiq_get_channels_by_ids`, `vidiq_user_channels` and `vidiq_similar_channels`. The remaining one, `vidiq_subscriber_insights`, has no "channel" in its name. For the brief's summary line, the listing's own description says vidIQ lets Claude research YouTube channels and competitors and analyze connected channels with YouTube Analytics.